Employees at a logistics company have formed a community committee and want to look up charities in Claude. They ask Dana, the organization owner of the company's Claude Enterprise account, to make that possible for the team.

Dana needs to add the Benevity connector, which gives Claude access to Benevity's database of nonprofit organizations. On Team and Enterprise plans, an organization owner sets it up in four steps:

1. Navigate to Admin settings > Connectors.
2. Select Browse connectors.
3. Find and select Benevity.
4. Select Add to your team.

No Benevity account or authentication is required, and the integration is free on paid Claude plans.